**Q: Our team fetches keys with a script, and today Claude Code says "Your apiKeyHelper script is failing". What actually went wrong under the hood?**

Claude Code ran the command configured in your `apiKeyHelper` setting and got no key back. With nothing valid to send, the request went to the API carrying a placeholder credential, and the API refused it with a `401`. A panel in the terminal tells you which of three things happened:

- The command timed out or exited with an error.
- It wrote nothing to stdout.
- It printed something other than the key, like a login banner or a log line.

Running the command directly in your shell reproduces the failure, and the message itself points you to `/status` for the script's error output.